The Compliance API Activity Feed starts recording at the point when the Compliance API is first enabled for an organization. Anthropic does not backfill activity that took place earlier. Access Transparency events are a special case: for an organization enrolled in Access Transparency, they are recorded even while the Compliance API is off. The feed can therefore contain some of those events dated before the first enablement.